**What does `after_id` do when listing Workspace members?**

*I'm new to APIs. On the Claude API's List Workspace Members endpoint I see `after_id` and don't understand what I'm supposed to put there.*

Think of it as a bookmark. `after_id` is an optional query parameter that takes the ID of an object to use as a pagination cursor, meaning a marker for where you are in the list. When you supply it, the endpoint responds with the page of results that comes immediately after that object.

On your first request you can omit it. To move forward, copy the `last_id` value from the response you just received and send it as `after_id`:

```
GET /v1/organizations/workspaces/{workspace_id}/members?after_id=<last_id from the previous response>
```